Getting an AI to suggest how jobs should be divided on a new project takes four pieces of information: who is on the team, each member's strengths, the project itself, and when it is due. Given those details, the AI is asked to propose a human-agent team roster containing one shared AI agent. This is the request made by the roster prompt in Claude Academy's "Building Effective Human-Agent Teams" course.